**One script call per claimed work item**

Claiming and launching are separate jobs when you give each Claude Managed Agents (beta) session a self-hosted sandbox without Kubernetes or your own polling code. A process on the host does the claiming. Your script does the launching: it runs once for every work item and starts a sandbox for just that session. With the script saved as `spawn.sh`, this `ant` CLI command starts the host process, called the poller:

```bash
ant beta:worker poll --on-work ./spawn.sh
```